**I edit content produced by Claude Fable 5.1. Which writing tendencies should I be scanning for?**

Three can appear in the text itself. Prose can run long and dense. Chat replies can carry less structure than the content needs. Summaries of retrieved sources can reproduce the source's wording without marking it as a quotation, so compare them with the originals. A fourth issue concerns your developers if the app does client-side compaction, meaning it has the model summarize the conversation so far. Those summaries from Claude Fable 5.1 can drop constraints, decisions, or exact details, and the remedy is to tell the model what to preserve.